# Worked example: revising a deck with comments

Priya uses Claude Desktop on third-party (3P), version 20.10192.0, with the Slides feature turned on. She made a quarterly deck in a task on Monday and opened it beside a different chat on Tuesday. Sharing designs and decks with other users isn't available in Claude Desktop on 3P, so she reviews the deck herself.

**She leaves two comments.** The first is a note, "check this total", which she doesn't send. The second reads "@claude shorten this title". Writing `@claude` sends a comment to Claude, and so does **Send to Claude**.

**The second comment is routed.** It goes to the chat or task that the deck was last open beside, which is Tuesday's chat. If that chat were unavailable, it would go to the task that made the deck. With both unavailable, a comment sent from the deck's own page starts a new task, unless the Claude tab is off. Had the deck been open beside a Code session, the comment would have gone to that session, in 20.3155.0 or later.

**Claude reads both comments.** In 19.56994.0 or later, Claude sees unsent comments too when it reads a deck's comments, so the note about the total is visible to it. An earlier release would have shown Claude only the thread that Priya sent.

**Claude responds without an approval.** In a chat, a task, or a scheduled run in the Claude tab, Claude can reply to the threads it sees without asking, and it can mark them resolved without asking. A Code session differs in that Claude asks before it replies.

**One request can't be met.** Priya wants the slide to use a connector for its total, but designs and decks can't use connectors.